Two capacity questions hold up the launch of a live-auction bidding assistant on Claude Opus 5.5. The team wants to know whether its usage tier includes any allowance for quicker responses, and whether a reseller partner working on Microsoft's cloud can get the same option.

Changes dated October 15, 2026 answered both. Claude Opus 5.5 received a default fast mode rate limit in the Start, Build, and Scale usage tiers, so an organization in one of those tiers had a fast mode limit by default. On the same day, fast mode for Claude Opus 5.5 became available on Claude in Microsoft Foundry for deployments hosted on Azure.

The hosting condition matters for the partner, who should confirm that its Foundry deployment is hosted on Azure. Both changes named Claude Opus 5.5 specifically.